If you don't want Claude Code's one-line session recap after a few minutes away from the terminal, you have two ways to switch it off: the **Session recap** row in `/config`, or `{"awaySummaryEnabled": false}` in a settings file. Sometimes one session should behave differently from what the key says, with the recap either on or off. That per-session override is `CLAUDE_CODE_ENABLE_AWAY_SUMMARY`, which wins over `awaySummaryEnabled` for that session.